Knowledge-synthesis, a skill in Anthropic's enterprise-search plugin, assigns authority levels to less formal source types when Claude judges confidence in search results. Chat messages that conclude a thread are moderate: informal but real-time. Mid-thread chat messages are lower, since they may not reflect the final position. Draft documents are low because they are not finalized. Task comments are contextual, and their authority depends on the commenter.